Code sessions resumed from an SSH host are, in Claude Desktop on third-party (3P), sessions that continue a conversation the user selected with `/resume`. An export to a new device doesn't move them, and its last screen lists them. Their conversations are saved on the SSH host, so the user can continue one on the new device by resuming it from the host. Other sessions on an SSH host don't move with an export either.